**In the research-agent demo, I assume I need to ask for the report separately once `/research` has finished its searches. Correct?**

No, the command is written so that a separate request isn't needed. The Synthesis step of `/research` in Anthropic's claude-agent-sdk-demos repository reads: "After all research is complete, automatically spawn report-writer". The report-writer is the subagent that the demo's README calls the Report Writer, which creates PDF reports with embedded visuals. The step has a condition attached: Claude is told to spawn it only once all research is complete. The result is meant to be a comprehensive synthesis created in `files/reports/`. Synthesis is the fifth and last step of the command's research strategy.